**We have both closers and prospectors on our team. Does the Common Room plugin frame its answers differently for each?**

It is written to. The plugin's `Me` context guide says the user's Persona in Common Room, returned by the `Me` object for the authenticated user, influences how outputs should be framed. For an AE or AM (Account Executive or Account Manager), Claude is told to focus on pipeline, deals, expansion and close timelines. For an SDR or BDR (Sales Development Representative or Business Development Representative), the focus moves to prospecting, warm signals and first-touch outreach. An Account Executive and a Sales Development Representative should therefore see different things emphasized in what Claude produces for them.